API keys play no part in Claude Models on Google Cloud (Anthropic managed). Setup for this offering creates a new Anthropic organization for the Google Cloud project, and the Claude Console doesn't let you create API keys for that organization. Requests authenticate with a Google OAuth 2.0 access token in an `Authorization: Bearer` header, and Google Cloud handles access.